Deciding which document to trust first when describing a product's risks and benefits depends on its regulatory status. A licensed or approved product relies on its package insert or device labeling where one is available, while an investigational product relies on its Investigator's Brochure (IB). Published literature may supplement either, and it becomes the basis of the discussion, with proper references, if none of those documents can describe the risks or benefits. This ordering governs Sections 2.3.1 and 2.3.2 of the FDA clinical protocol template in the anthropics/healthcare repository's clinical-trial-protocol skill.